**`mcp_server_id` is not a connector's `id`**

`mcp_server_id` is the field of `admin_connector_request_resolved` that identifies the directory connector a member's request was for. The activity itself is how the Compliance API's Activity Feed records certain decisions on connector requests in Claude Enterprise. Despite the field's name, its value shouldn't be handled as the `id` of one of the organization's connectors. A second caveat applies to decisions made in claude.ai: there the value can be an older identifier. Connectors and requests are read through the Connectors API, in beta and closed to organizations with HIPAA readiness enabled.